**Q: I assumed the default hold notice in claude-for-legal's legal-hold skill only covers company email and shared drives. Is that all?**

No, it reaches further. The default template in the litigation-legal plugin's legal-hold skill lists seven places where the preservation obligation applies:

- Email, including sent, archived and deleted folders
- Slack/Teams/messaging platforms
- Shared drives and cloud storage
- Personal devices used for company business (BYOD, or bring your own device)
- Paper documents
- Voicemails
- Calendar entries and meeting notes

A custodian, meaning a person who receives the notice, therefore has to think about a personal phone used for work and about paper files as well as the mailbox. This list comes from the default template, which the skill uses only when no house template is configured.